**How can a launch script decide which claude.ai Project my Claude Code usage gets reported under?**

Have the script set `CLAUDE_CODE_ATTRIBUTION_PROJECT` in the launch environment, with the Project's UUID or ID as the value. The variable requires Claude Code v2.1.305 or later.

```bash
export CLAUDE_CODE_ATTRIBUTION_PROJECT="your-project-id"
claude
```

Several things can name the Project, and this variable wins over the others: it takes precedence over the `/project` command, the `attributionProject` setting and your organization's default. Higher precedence doesn't change when the value goes out, though. Claude Code sends it under the same conditions as the `attributionProject` setting.